Two subsidiaries of a moving-services group drop their signed log statements from Anthropic into one shared storage bucket, and a developer must work out which file belongs to which company without trusting the file names.

The files are checkpoints from Claude Platform's transparency log, a beta part of Access Transparency (available to eligible customers). Each organization has one log, identified by an origin string:

```
axt.anthropic.com/<your organization UUID>
```

The origin never changes for the life of the organization, so it is a stable label. Every checkpoint states three things: the origin, the log's current size, and the root hash that commits to every leaf (entry).

The developer takes each organization's UUID from the Organization page in the Claude Console, builds the expected origin from it instead of reading it from an API response, and matches that string against the origin each checkpoint states.